Automating repetitive legal work without writing code is the subject of an account by Mark Pike, a product lawyer who serves as Associate General Counsel at Anthropic. Pike explained that his team builds workflows with Claude to handle chores like contract redlining and marketing content review. Anthropic published his account on December 8, 2025, under the title "How Anthropic's legal team cut review times from days to hours with Claude."